Before Claude gives an answer on the Claude API, it may work through the problem first, and that preliminary work is called thinking. A second question is how many tokens the complete response should take, counting both how frequently Claude does that work and how far it goes. The control that answers this second question is effort.